While porting error handling, a junior programmer wanted to reword an awkward Python error message into something clearer. The run1-toml difference report in Anthropic's code-migration-kit-with-claude-code repository argued against it, treating error messages as part of the parity surface, the observable behavior compared with the original.

In its toml 0.10.2 comparison, the rulebook-guided Translation A kept `"You can only dump an object to a file descriptor"`, while the scratch Translation B rewrote it as `"dump() requires a sink with a write() method"`. Amendment 8 proposed an exceptions row for rulebook section S2. Encoder-side Python `ValueError` would map to JavaScript `Error` and `TypeError` to `TypeError`, with byte-identical messages. Because the rulebook had no such row, Translation A had improvised the mapping twice.